**Why a spun-down container forgets the conversation**

Claude Agent SDK session transcripts live on the container's filesystem by default, so a shutdown takes them away unless a copy is kept elsewhere. That matters in the hybrid session pattern, because its containers are stopped during idle periods, on an idle timeout that you set with your hosting provider according to how often users are likely to come back. For the session to survive those stops, the pattern cannot run without the adapter that mirrors transcripts to durable storage, the `SessionStore`.